Your Anthropic account team is the first contact when your organization can't delete the storage destination of a customer-owned Amazon S3 bucket in Enterprise Frontier Safeguards (EFS, in beta). That happens, for example, on Claude Platform on AWS once a workspace has used the destination. Speak with the team before you remove Anthropic's access, which means removing the bucket's IAM roles.